"The connected ERP and legal platform for private capital" is the phrase that the Claude marketplace listing uses for Carta, with ERP standing for enterprise resource planning. Someone who wants to connect that platform to Claude can find the entry at claude.com/marketplace/plugins/carta. The page presents Carta as an integration and carries an "Add to Claude" link for adding it.